Fatima's platform team built a relay that tidies model replies before returning them: it strips fields it doesn't recognize and renumbers tool calls to match internal logs. Outbound requests pass untouched, yet Claude Code users still see a notice that their session isn't eligible.

The tidying conflicts with what Claude Code expects of an LLM gateway. Where the upstream accepts the format that the gateway receives, Claude Code expects the gateway to pass requests and responses through unchanged. On the return path, that means delivering responses and streaming events without dropping fields or rewriting tool-use IDs.

One field matters specifically for auto mode, where a classifier checks actions before they run and the server performs most checks wherever server-side checks are on. The gateway keeps `safeguard_results` to let those checks' results through. Fatima's team should stop both the stripping and the renumbering.